**Q: I've just started using the partner-built Zoom plugin for Claude, and my Linux project with the Zoom Video SDK won't build. Does the plugin have anything for that, or only planning help?**

It does. The Zoom plugin, a partner-built Claude plugin in Anthropic's knowledge-work-plugins GitHub repository, includes a troubleshooting page for the Zoom Video SDK on Linux titled "Common Build Errors". The file is `partner-built/zoom-plugin/skills/video-sdk/linux/troubleshooting/build-errors.md`.

The page sorts problems into five groups: CMake errors, linker errors, header include errors, runtime errors and compiler errors. Entries name the error, usually by its message, such as "Could not find glib-2.0" or "libvideosdk.so: cannot open shared object file", and give a fix. Most fixes are a shell command or a few lines of CMake.